How often should a smart speaker with a small screen check whether its owner has approved a Zoom sign-in? Aisha, a hobbyist building one, was about to pick a number herself. In Zoom's Device Authorization Flow, the device must respect the polling interval returned by the `/devicecode` endpoint, which is usually 5 seconds.

The unit matters. The `interval` value is in seconds, so the example in the Zoom plugin's OAuth flows guide (anthropics/knowledge-work-plugins) multiplies it by 1000 to get milliseconds before using it with `setTimeout`:

```javascript
const pollInterval = interval * 1000; // Convert to milliseconds
let currentInterval = pollInterval;
```

An `interval` of 5 becomes a wait of 5000 milliseconds. The guide keeps the working value in `currentInterval` because a `slow_down` response from the token endpoint raises it by another 5 seconds.